**A teammate's role with `AnthropicReadOnlyAccess` has no STS trouble on Claude Platform on AWS, but my hand-written policy gets 403s that mention STS. What's the difference?**

The managed policy already includes permissions that yours probably omits. Claude Platform on AWS requires every calling principal to be allowed `sts:GetWebIdentityToken` and `sts:TagGetWebIdentityToken`. A principal has both already if it holds administrator access or one of these AWS managed policies:

- `AnthropicFullAccess`
- `AnthropicLimitedAccess`
- `AnthropicReadOnlyAccess`

A custom IAM policy gets nothing for free and has to grant both actions itself. With one of them missing, the request returns a 403 `permission_error` that names the denied action. Add both to your policy, or attach whichever of the three managed policies fits the role.